**Billing an early tester more than their testing cap**

A developer whose Linked billing app has just gone live may find that an early tester can still be billed only up to, say, $30 USD a month. That amount changes when the customer raises it or removes it, which the live state allows. The reason, in the Claude Platform OAuth beta, is that a spend cap the customer saved while the app was in testing stays in place after launch.